`output-300k-2026-03-24` is a beta header for the Message Batches API that allows up to 300k output tokens. It is supported by Claude Opus 5.5, Claude Opus 5, Claude Sonnet 5.5, Claude Sonnet 5, Claude Haiku 5.5, Claude Opus 4.8, Claude Opus 4.7, Claude Opus 4.6, and Claude Sonnet 4.6. For Claude Opus 4.8, the synchronous Messages API limit is 128K output tokens by comparison.

```
output-300k-2026-03-24
```